Lena joined a team whose shared Python `chat()` wrapper for Claude on Amazon Bedrock returns just two things: the reply text and the list of content parts. She needs to know when Claude is asking for a function to be run, and she would rather not change the wrapper today.

Normally the signal is the response's top-level `stopReason` field, which equals `"tool_use"` when Claude wants to call a tool. This wrapper does not surface that field. Lena can still detect tool use by checking the returned parts list for an entry with a `toolUse` key:

```python
text, parts = chat(messages, tools=tools)
wants_tool = any("toolUse" in part for part in parts)
```

If `wants_tool` is true, she extracts the tool information from that part and runs the requested function. The wrapper can be extended later to return `stopReason` directly.